**Checkmark bullets in a slide's XML: how?**

Set a bullet font and a bullet character in the paragraph properties. The PowerPoint XML Reference in the Pitch Agent plugin's pitch-deck skill (anthropics/financial-services) puts this `<a:pPr>` on every bulleted paragraph:

```xml
<a:p>
  <a:pPr marL="342900" indent="-342900">
    <a:buFont typeface="Wingdings" panose="05000000000000000000" pitchFamily="2" charset="2"/>
    <a:buChar char="&#252;"/>
  </a:pPr>
  <a:r>
    <a:rPr lang="en-US" sz="1400" dirty="0"/>
    <a:t>First bullet point</a:t>
  </a:r>
</a:p>
```

`<a:buFont>` selects Wingdings, and `<a:buChar char="&#252;"/>` picks character `&#252;`, which is the checkmark in that font. The example repeats the same block, with `marL="342900"` and `indent="-342900"`, for the second bullet. The skill says to do direct XML edits on a backup copy, never on the original file.